Copying a snippet from an older integration, a developer on a concert-ticketing assistant wrote a check that reads `X-Webhook-Signature`, computes a hash and compares the two. Notifications from Claude Managed Agents all get turned away by it.

A single `X-Webhook-Signature` header is not the wire format of Managed Agents webhooks, the POST requests that Anthropic sends when a resource changes state. Every delivery is HMAC-signed and carries three headers: `webhook-id`, `webhook-timestamp` and `webhook-signature`. The home-made check should be deleted, and the headers passed untouched to the SDK along with the raw body. In Python with Flask:

```python
event = client.beta.webhooks.unwrap(
    request.get_data(as_text=True),
    headers=dict(request.headers),
)
```

Here `client` is `anthropic.Anthropic()`, with the endpoint's `whsec_` secret set in `ANTHROPIC_WEBHOOK_SIGNING_KEY`. The call verifies the signature and returns the parsed event.